A developer runs a bookkeeping assistant that reconciles a month of invoices by calling a dozen lookup tools in a row. Users stare at a spinner for a long time, decide the app has frozen, and reload the page.

Progress updates on Claude Platform address this. They are short notes that Claude writes between tool calls, covering what it found and what it does next. Their audience is the person watching the agent, and they are not Claude's reasoning. Shown as a status line in place of the spinner, they keep a long task from looking stalled.

On the Messages API, with a supported model such as Claude Opus 5.5 (`claude-opus-5-5`), the developer sets `thinking.display` to `"updates"` and sends the `thinking-display-updates-2026-08-18` beta with each request, because that display setting is in beta.